Google support arrives as a Cargo feature in Rust and as a second package in Ruby and PHP. The install commands show the difference:

```bash
cargo add anthropic --features google-cloud
gem install anthropic googleauth
composer require anthropic-ai/sdk google/auth
```

Rust code then calls `anthropic::platforms::google_cloud::Client::from_env()?`, Ruby code calls `Anthropic::GoogleCloudClient.new`, and PHP code declares `use Anthropic\GoogleCloud\Client;` before `new Client()`. All three produce a client, currently in beta, for Claude Models on Google Cloud (Anthropic managed), where Anthropic operates the Claude API.